`qa_company_fundamentals` is the LSEG tool behind the "Pull Historical Fundamentals" step of `/research-equity`, an equity research command in the partner-built LSEG Financial Analytics Plugin from Anthropic's financial-services repository. The command calls it for the last 3-5 fiscal years of a company's data. From what the tool returns, the command extracts revenue growth, margin trends, leverage and the earnings trajectory.